On Monday, a developer tuning prompts for a veterinary clinic's appointment chatbot reopens the Claude Console and can't find the experiments she ran on Friday. The option for passing a prompt to a teammate is unavailable as well, and she suspects her browser cleared its storage.

The cause is the workspace, which began using the company's own key earlier that week. In a workspace that uses a customer-managed encryption key (CMEK), the Playground in the Claude Console has **History** and **Share** turned off, and new prompts and responses aren't saved in the browser.

Since the Playground won't keep Friday's work in such a workspace, she should copy any prompt worth keeping into her repository as she goes, and hand prompts to teammates from there.